Some internal control problems deserve the attention of those charged with governance while remaining less severe than a material weakness, which involves a reasonable possibility that a material misstatement will not be prevented or detected on a timely basis. The problem can be a single deficiency or several in combination. For SOX testing, the audit-support skill of the finance plugin in Anthropic's knowledge-work-plugins repository names this category a significant deficiency.